**I rebuilt the proxy image for our MCP tunnel on Docker Compose. Should I overwrite it in `.env` with the published digest?**

Keep your rebuilt one. When you prepare a Claude Enterprise MCP tunnel upgrade on Docker Compose, handle `PROXY_IMAGE` and `TUNNEL_CLIENT_IMAGE` in `.env` separately:

- If you rebuilt and pinned that image for the new release in the previous step, leave it as it is.
- Otherwise, set it to the new release's digest.

So if only your proxy image was rebuilt, `PROXY_IMAGE` stays and `TUNNEL_CLIENT_IMAGE` gets the new digest. Both values must be digests that you verified or built. One reason is that the daily renewal also runs whatever image `PROXY_IMAGE` names.